Claude Code has shortened the time RAINN (the Rape, Abuse & Incest National Network) needs to build a messaging integration, according to its CTO, William Bondurant. He said an integration like Signal used to be months of engineering work, and that RAINN's small team can now stand one up in a fraction of the time. He also said that when RAINN doesn't have to spend on building a channel by hand, that funding can go to its victim services.